**Event briefing: "Back to Individual Contributor (IC)"**

Anthropic's claude.com site listed a webinar titled "Back to Individual Contributor (IC)", scheduled for December 17, 2026, from 5:00 to 6:00 PM PT. It belongs to the Guest Lecture Series on Engineering Leadership. The listing carries a disclaimer: the speaker's views are their own and don't represent Anthropic.

**Speaker.** The featured speaker is Ryan Law, Senior Principal Software Engineer at Grab. He had been Head of Engineering at Grab and moved from that post back to an individual contributor role, abbreviated IC. He had switched between the manager track and the IC track before this move.

**What he is to share.** Two personal subjects are planned for the hour. One is how Law decided that an IC role was right for this stage of his career. The other is what he is still learning about leading as an IC while AI agents fundamentally change how software gets built.

**What attendees are meant to take away.** The listing says attendees will leave with a picture of what being a senior IC looks like in the AI era, along with some perspective for thinking through their own path. The session is also intended to help them decide whether a move between IC and manager fits where they are now. That question is treated in either direction, from manager to IC or from IC to manager, with lessons from someone who has switched more than once.